**Q: I already keep notes about my job in `~/CLAUDE.md`. The product-legal setup will pull from that to prefill my answers, won't it?**

A: It's instructed not to. The cold-start-interview skill in the product-legal plugin (Anthropic's claude-for-legal repository) tells Claude not to read your home-directory `~/CLAUDE.md`, `~/user.md`, personal Claude history, other conversations or other personal memory to pre-populate the interview. The only inputs are the answers you type and the documents you point at or paste in.

If something relevant came up earlier in the same conversation, such as your company's name, Claude is to ask before using it. The orientation states the rule directly: "Nothing gets folded into your configuration unless you type it or approve it."